**How much access did sharing a scan project grant?**

When a Claude Code Security scan project is shared with the organization, its members receive either `read_only` or `full` access. The Compliance API endpoint `GET /v1/compliance/activities` shows which one on the `claude_code_security_scan_project_visibility_updated` activity, in the optional `access_level` field. Only sharing events fill it in, so an activity that records a project being made private has no access level set.